Asked to set a shared monthly amount for the procurement group, Gabriela has no idea what figure is sensible. She also doesn't want to discover on the last day of the month that the money ran out without warning.

Pooled group budgets in Claude Enterprise, which give a group one shared monthly budget, help with both concerns. The setup suggests an amount based on the group's recent usage, so Gabriela has a starting figure grounded in what procurement has been spending. After that, admins with billing permissions receive email alerts at 50%, 75%, 95%, and 100% of a budget. Since Gabriela holds billing permissions, she would get an email at each of those four points as the group's spending climbs.